**Q: Our web page embeds Zoom meetings, and gallery view keeps failing while performance is poor. Is there a usual culprit?**

Often it is missing cross-origin isolation. The partner-built Zoom plugin for Claude, in the anthropics/knowledge-work-plugins GitHub repository, includes a Zoom Meeting SDK Web reference titled "Web: SharedArrayBuffer and Gallery View". That reference says many Meeting SDK Web issues that mention gallery view or performance are caused by missing cross-origin isolation. Cross-origin isolation is a state the browser reports through `window.crossOriginIsolated`, which should be `true` for features that depend on SharedArrayBuffer. The reference says "many" issues and does not say all of them, so confirm the isolation state in the browser before assuming it explains your case.